**Is a late result always the last word on a tool call?**

*Experienced with the Claude Messages API, new to async tools. I assumed the pattern was exactly two results: "running", then the outcome. Our build takes several minutes and hits warnings early.*

There can be more than two. With async tools, you answer a slow call at once with a `tool_result` whose `status` is `"running"`, and any result sent afterwards is a late result. A late result can itself be a running result, which makes it a progress update. Reuse the original call's `tool_use_id`:

```json
{
  "type": "tool_result",
  "tool_use_id": "toolu_07",
  "content": "Job 31: build still running. Warning in module auth",
  "status": "running"
}
```

Two results for one call need a response from Claude between them, and nothing may follow the final result.